A property manager has finished a skill, a set of reusable instructions for Claude, that drafts lease renewal letters. The letters are good. His remaining worry is whether Claude will pick the skill up at the right moments. That question is about triggering: when Claude decides to use a skill.

The `skill-creator` skill, in the skill-creator plugin of anthropics/claude-plugins-official, handles this with the skill description improver. It is a separate script that optimizes the triggering of a skill, and the description is the target because the `description` field is a skill's primary triggering mechanism. The suggested time to run it is after the skill is done, which is where the property manager now stands. The skill also says that the order is flexible, so running it last is not a strict requirement.